`events->send()` with a `user.message` event is how PHP code assigns work to a Claude Managed Agents session (beta namespace). The event is an array with two keys: `type`, set to `user.message`, and `content`, a list of blocks. The agent's reply text is read from the session event stream, where it arrives as `agent.message` events, so that stream should be open before the call.

```php
$client->beta->sessions->events->send(
    $session->id,
    events: [
        [
            'type' => 'user.message',
            'content' => [['type' => 'text', 'text' => 'Review the auth module']],
        ],
    ],
);
```